**Which abilities does a museum's catalog agent come with?**

Before launch, the lead developer for a museum's collection database wants a plain inventory of what the cataloging agent can do out of the box, so she can cross off whatever it does not need.

On Claude Managed Agents (beta), the agent toolset contains eight built-in tools in four groups:

- **Reading files in the sandbox:** `read`, `glob` and `grep`.
- **Changing files in the sandbox:** `write` and `edit`.
- **Running commands:** `bash` runs any command, and that includes requests to allowed hosts.
- **Reaching the web:** `web_fetch` and `web_search` return pages and search results, which arrive through Anthropic's servers.

All eight are enabled by default. An agent that finds object records and corrects typos in them needs tools from the first two groups only, so `bash` and both web tools can be disabled.